A small business owner who wants to see Delegation, Description, Discernment and Diligence working together on one practical project can watch a 10-minute video on Claude Academy. Those four dimensions make up the 4D Framework, and the video combines them to automate a workflow for common small business tasks, with the aim of a repeatable process augmented with AI. It belongs to the course AI Fluency for Small Businesses, in the lesson titled "Tying it all together".